Unlike navigation and screenshots, a click needs no return value from a custom driver for Claude's beta browser toolset. The driver clicks `input.target` in the tab `input.tab_id` and finishes; Claude, for example `claude-opus-5-6`, then gets "Clicked." as the result. A TypeScript implementation resolves `Promise<void>` and a Python one returns `None`. The member is `left_click`, its input type is `BetaBrowserLeftClickInput`, and its TypeScript body, with `backend` as your automation wrapper, can be one line:

```typescript
await this.backend.click(input.target, input.tab_id);
```